**Q: New to this. Once Microsoft 365 is connected, can Claude for Manufacturing write to it or post in Teams?**

Writing is off unless an administrator enables it, and writing to Teams is not available at all. The known-systems registry in the plugin's `custom-connector` skill lists Microsoft 365 as a Tier 1 supported system, one of the four connectors the plugin works with once connected. It is reached through an Anthropic connector that is read-only by default. Write access is an admin opt-in, and the registry states that there is no Teams write path.